**Q: In smb-onboard, the interview about the business comes first and the tool connections come after, correct?**

The order is the reverse in the happy-path sequence for smb-onboard, the onboarding skill of Anthropic's Small Business plugin. Once the bookkeeping ledger is connected, Claude immediately runs the `cash-flow-snapshot` skill. It then connects a second tool, mail of the owner's choice. The business interview starts only after both steps.

In the example transcript, a made-up hardware store owner connects Xero, and the snapshot of the last 30 days shows AUD 4,200 net cash in for the month and AUD 6,100 in outstanding invoices. She then connects Gmail so that invoices can be cross-referenced with email threads. After that, Claude begins asking about the business.